**Apex help in the Cirra AI Salesforce Admin plugin?**

That is the job of the sf-apex skill. According to its description in the Claude marketplace, sf-apex both generates and reviews Salesforce Apex code, applying "2026 best practices and 150-point scoring", and it does this work using the Cirra AI MCP Server. The listing names the kinds of work it is meant for: writing Apex classes, triggers, test classes and batch jobs, among other tasks. A developer with Cirra AI Salesforce Admin can therefore use the same skill to draft a new trigger or to get a review of existing Apex code.